**Q: Are Claude Code's logged raw API bodies a complete record of the content our OTel backend can get? Asking about Code Mode.**

No, they aren't necessarily complete. `OTEL_LOG_RAW_API_BODIES` makes Claude Code log the Anthropic Messages API request and response bodies, which can hold the system prompt, earlier user and assistant turns, and tool results. In Code Mode, output that code read but never passed back to Claude can be absent from those bodies.

The same output can still reach your OpenTelemetry backend when `OTEL_LOG_TOOL_CONTENT` or `OTEL_LOG_TOOL_DETAILS` is set. Reading the bodies alone can therefore understate what was exported. To work out what a Code Mode session can send, check whether either tool variable is set and review it separately from raw body logging.